A beekeeping supply shop has a working cURL test that asks Claude a customer question through its AWS account. The owner's contractor will rebuild it in Python and wonders whether the SDK spells the model name differently from the raw HTTP call.

It does not. On the `bedrock-mantle` endpoint of Claude in Amazon Bedrock, a request identifies the model with an ID such as `anthropic.claude-opus-5-5`, and that one string serves cURL, Python, TypeScript, C# and Go alike. The contractor copies it straight across:

```python
from anthropic import AnthropicBedrockMantle

client = AnthropicBedrockMantle(aws_region="us-east-1")

message = client.messages.create(
    model="anthropic.claude-opus-5-5",
    max_tokens=1024,
    messages=[{"role": "user", "content": "When should I add a second hive box?"}],
)
```

In C# and Go the field is written `Model`, with the same value. The AWS account must have Amazon Bedrock model access enabled for the chosen model.